**If I send one new opening message when updating my Claude Managed Agents deployment, does it get appended to the ones already there?**

It does not. On the beta Update Deployment endpoint (`POST /v1/deployments/{deployment_id}`), `initial_events` is a full replacement, so the array you send becomes the whole list. To add an event, include the existing ones along with it. The array must hold at least 1 event and at most 50, and the field cannot be cleared. Omit it to keep the current events. An initial event looks like this:

```json
{
  "type": "user.message",
  "content": [
    {"type": "text", "text": "Compile yesterday's orders into report.md."}
  ]
}
```